**Our controller asked what control stops an employee from running their work up on another department's bill. I figured Claude flags mismatches?**

It doesn't. In Usage and Cost Analytics API reports by project and project tag, a beta feature for Claude Enterprise organizations with access to project tags, attribution is self-reported. People decide which claude.ai project to work in, and people decide which tags, such as a `cost_code` value, that project carries. Claude doesn't check whether the work fits the project or the tag. A row for `CC-4410` therefore shows usage from projects that had that value when the usage occurred, whatever the work was actually for. Tell your controller this before any department is charged from these numbers.